Once tests complete, a bookstore inventory tool's agent queues two requests: one releases Claude from its pause, and another carries the test output. The developer would like a single request.

Async tools on the Claude Messages API allow that. In this feature, a slow custom tool call is first answered with `status: "running"`, and Claude may then call the declared `wait` tool. When the work finishes, both results can travel in one `user` message, as in the documented example with `claude-opus-5-6`:

```json
{ "role": "user", "content": [
  { "type": "tool_result", "tool_use_id": "toolu_02", "content": "A result arrived." },
  { "type": "tool_result", "tool_use_id": "toolu_01", "content": "227 passed, 1 failed: test_login" }
] }
```

The first block answers the `wait` call, `toolu_02`. The second is the outcome for the `run_tests` call, `toolu_01`, and it ends that call because it has no `status: "running"`.